The quickdesign skill in anthropics/claude-plugins-community sets an order of work for multi-segment UGC (user-generated-content style) videos, which are built from several clips joined together. Claude generates the video clean, with no subtitles from the Seedance video model, and then runs `quickdesign video subtitle` on the final concatenated file rather than on each segment. This keeps caption timing continuous and avoids captions restarting at the cuts between segments.

```bash
quickdesign video subtitle ./final.mp4 -o ./final-subbed.mp4 --wait
```